Turning a purchase order into a bill in QuickBooks Online or Xero from Claude corresponds to a tool called `convert_purchase_order_to_bill`. Applying credits is split across two tools, `apply_credit_memo` for credit memos and `apply_vendor_credit` for vendor credits. These three names appear in the tool list that the Claude marketplace on claude.com shows for the accounting plugin NumbersGame MCP.